**Q: I assumed the caret is how you write powers on any calculator. Does `^` work with the sample calculator tool in Anthropic's tool evaluation cookbook?**

No. The example calculator tool in the Claude Cookbook "Tool evaluation" recipe (September 2025) requires Python-style `**` for exponentiation. In the recipe's sample report (its Python agent loop sets the model to `claude-sonnet-4-6`), agents that first tried `^` got an error and had to retry with `**`. That happened in the mortgage payment task and in the quadratic equation task. An expression that the tool accepted in the standard deviation task looks like this:

```python
(57.95918367346939)**0.5
```

It returned 7.61309291112813. The tool has no description in its schema, so nothing told the agents about the `**` syntax in advance.